**My PHP app has an AWS session token as well as a key pair. Where does it go in the Claude client for Bedrock?**

The Anthropic PHP SDK takes it as `securityToken`, one of four named arguments to `Bedrock\Client::withCredentials`, which builds a client for Amazon Bedrock's `bedrock-runtime` endpoint:

```php
<?php

use Anthropic\Bedrock;

$client = Bedrock\Client::withCredentials(
    accessKeyId: getenv('AWS_ACCESS_KEY_ID'),
    secretAccessKey: getenv('AWS_SECRET_ACCESS_KEY'),
    region: 'us-west-2',
    securityToken: getenv('AWS_SESSION_TOKEN'),
);

$message = $client->messages->create(
    maxTokens: 256,
    messages: [
        ['role' => 'user', 'content' => 'Hello, world']
    ],
    model: 'global.anthropic.claude-opus-4-6-v1',
);
echo $message->content[0]->text;
```

Claude's reply is the `text` of the first entry in `content`. This example targets Claude Opus 4.6, and on Bedrock the models numbered 4.6 or lower don't support API version `2026-10-21`. The latest SDK sends that version by default, which can produce a 400 error, so pin the last major SDK version that precedes it.